What belongs in the `aud` claim of a client assertion, the JWT that a Linked billing (beta) back end presents to `auth.claude.com`? The developer reads it from the Claude Console and configures the identity provider to issue tokens with a precise match. To see it, save the OAuth app's settings on the **Client authentication** tab, which then shows the value as **Expected audience**.